`Invalid signature in thinking block ... bound to a different conversation` is a 400 error from the Claude API. It appears when a conversation history that contains thinking blocks is edited and then replayed. On Claude Fable 5.2, Claude Mythos 5.2, Claude Opus 5.6 and Claude Sonnet 5.6 it applies on every account. On Claude Fable 5.1, Claude Mythos 5.1, Claude Opus 5.5, Claude Sonnet 5.5 and Claude Haiku 5.5 it applies with preserved thinking.